# Which request to send: the Claude API or Claude Platform on AWS

Update Compliance Settings is a beta endpoint that changes an organization's Compliance Settings, including whether the Compliance API is enabled. Its method and path, `POST /v1/organizations/compliance_settings`, and its JSON body are the same in both curl commands below. The host and the authentication differ by platform.

**Calling the Claude API directly.** Send the request to `api.anthropic.com` and authenticate with an API key as a bearer token.

```bash
curl https://api.anthropic.com/v1/organizations/compliance_settings \
    -H 'Content-Type: application/json' \
    -H 'anthropic-version: 2026-10-21' \
    -H "Authorization: Bearer $ANTHROPIC_API_KEY" \
    -d '{"state": {"type": "enabled"}}'
```

**Calling Claude Platform on AWS.** Send the request to the regional AWS host and sign it with SigV4, using AWS credentials.

```bash
curl https://aws-external-anthropic.$AWS_REGION.api.aws/v1/organizations/compliance_settings \
    -H 'Content-Type: application/json' \
    -H 'anthropic-version: 2026-10-21' \
    --aws-sigv4 "aws:amz:$AWS_REGION:aws-external-anthropic" \
    --user "$AWS_ACCESS_KEY_ID:$AWS_SECRET_ACCESS_KEY" \
    -H "x-amz-security-token: $AWS_SESSION_TOKEN" \
    -H "anthropic-workspace-id: $ANTHROPIC_AWS_WORKSPACE_ID" \
    -d '{"state": {"type": "enabled"}}'
```

| | Claude API | Claude Platform on AWS |
|---|---|---|
| Host | `api.anthropic.com` | `aws-external-anthropic.$AWS_REGION.api.aws` |
| Credentials | `Authorization: Bearer` with the API key | SigV4 signature with access key, secret key and session token |
| Workspace header in the command | None | `anthropic-workspace-id` |

The region appears twice in the AWS command, once in the host name and once in the `--aws-sigv4` argument, and both come from `$AWS_REGION`.

When the update succeeds, the endpoint answers HTTP 200 and returns a `BetaComplianceSettings` object. An example body is `{"state": {"type": "enabled"}, "type": "compliance_settings", "access_transparency": {"type": "disabled"}}`, in which `state` shows the Compliance API as enabled.